**`project_ids[]` results, by kind of session**

`project_ids[]` on the Claude Compliance API's remote session list (Claude Enterprise, new projects experience only) brings back several kinds of records:

- The project's conversation and threads, along with scheduled task runs that happen inside them.
- Most, though not all, sessions that moved in from a classic project.
- Possibly, scheduled task runs with a separate session, provided they started on or after November 24, 2026.

The last two groups retain their original `product_surface`, the field naming the product that created a session. An example value is `cowork_remote`; a Claude Code scheduled task run has `null`.